**Q: How do I tell whether the standard workload authorization grants setup is safe for my self-hosted Claude Managed Agents server before I allow any hosts?**

List agents through the API, then find that call's `/v1/agents` `request` line in a server's `info`-level log. There are three outcomes:

- With status `200` and no `workspace` field, you can go on.
- If the line is missing or shows another status, fix the call or the log level and try again.
- If a `workspace` field is present, stop, because the standard steps can open other hosts.

For that last case, read the rules for `config.mcp.allowed_hostnames` in the documentation in your release's archive. Workload authorization grants are in beta.